The cache-safe pattern for status lines in a Claude API conversation consists of two rules. First, text that differs per request goes at the very end of the newest user turn, after the last cache breakpoint. Second, every earlier turn is resent unchanged on later requests, with its old status line still inside, stale or not. Both rules follow from how the Claude prompt cache works: it matches the request prefix byte for byte, and an edit at any point invalidates everything after that point.